**Q: We want our developers to sign in to Claude Code through SSO while inference runs in our own cloud account. What is the shortest route to a working Claude apps gateway?**

The Claude apps gateway is a self-hosted service that sits between Claude Code clients and your model provider. The minimal path has five parts:

1. Register an OAuth client in your identity provider.
2. Provision a PostgreSQL database.
3. Write a `gateway.yaml` configuration file.
4. Run the gateway alongside Postgres with Docker Compose.
5. Verify sign-in end to end.

The quickstart configuration uses Amazon Bedrock as the upstream, meaning the provider that serves the models. To use a different provider, swap the `upstreams` block in `gateway.yaml`. Deploy the gateway on your private network, because Claude Code's `/login` refuses a gateway on a public address.